The CLM integration in the nda-review skill of Anthropic's commercial-legal plugin (claude-for-legal repository) applies only if a CLM system is connected. The skill triages NDAs into GREEN, YELLOW and RED, and each result has its own handling. For GREEN, Claude is to offer to create the CLM record in the standard NDA workflow. For YELLOW, it offers to create the record with a note attached listing the flagged items. For RED, it does not create a record, because the lawyer decides what happens next.